**Honestly, I'd rather not click through KMS screens. What would I type into Claude Code to get my own Google key configured?**

Enter this in Claude Code:

```text
/claude-api help me configure a customer-managed encryption key with Google Cloud KMS
```

That lets Claude Code set up customer-managed encryption keys (CMEK) with Google Cloud KMS for you. The feature's prerequisites still apply. In Claude, CMEK must be turned on for your organization, the Compliance API must be on, and Anthropic must have approved the organization for Access Transparency. In Google Cloud, the Cloud KMS API has to be on, and creating the key takes `roles/cloudkms.admin` or equivalent.